# Questions to ask before working in a connector's app in Claude

Some connectors in claude.ai, the Claude desktop app, and Claude for iOS and Android are interactive: they put an app from the connected service into the conversation, where you can click, filter, or edit. The questions below help you judge such an app.

**Who is responsible for what the app shows?**
The connector's developer provides the app and is responsible for its content. Your trust in the app should go no further than your trust in that developer.

**How can I tell how much review Anthropic has done?**
Check the connector's verification label, which is Verified, Community, or Custom. The label reflects how closely Anthropic has reviewed the connector.

**Does the app run with any isolation?**
Yes. Claude runs every interactive connector's app in a sandboxed frame.

**What about outside websites?**
A connector has to declare ahead of time which external domains its app needs.

**How far can the app go in my account on the service?**
It can do what you allowed when you connected the connector to Claude. Within that access, the app can use its own connector's tools without prompting you, and a change can reach the service immediately. Check what a button does before selecting it, as you would on the service's own site.

**What if I decide that I don't want the app?**
Block the tool that opens it. The rest of the connector's tools keep working, but a request that used to bring up the app may get no answer.